For years, a job board has parsed résumés with a trick: define a dummy function whose inputs match the candidate table, then make the model call it. On Claude Fable 5.2 the trick returns a 400 `invalid_request_error`, since forced tool use (`tool_choice` of type `any` or `tool`) isn't supported.

Two features deliver schema-valid JSON instead. Strict tool use keeps the function: set `strict: true` and send

```json
"tool_choice": {"type": "auto"}
```

JSON outputs are the other replacement.

Both belong to structured outputs, which has one exception. In an organization with customer-managed encryption keys, structured outputs aren't available for Claude Fable 5.2 or Claude Mythos 5.2, so neither replacement works. Code in such an organization leaves out `strict` and validates the tool input itself before writing to the table.